**Claude Fable 5.2 gets 99.4% in Hindi and Claude Haiku 5.5 gets 96.6% on Global-MMLU. I'm putting that in a slide as a model ranking. Fair?**

No, those figures don't support a ranking. Each zero-shot score on Global-MMLU, a 42-language extension of the MMLU test set, is a percentage of the same model's English score, with English set at 100% for every model. The 99.4% says how close Claude Fable 5.2's Hindi comes to its own English, and the 96.6% does the same for Claude Haiku 5.5, so the two numbers have different baselines. Use the table to compare languages within one model. Even there, differences of less than about 1 percentage point are within measurement noise: Claude Fable 5.2's Hindi (99.4%) and Arabic (99.6%) are not meaningfully apart.